**Unresolved `rm -rf` variables and transcript tampering in Claude Code**

An `rm -rf` aimed at a variable that can't be resolved from context began to prompt a question before it ran, as of July 8, 2026. On the same date, attempts to tamper with session transcript files started being blocked by a rule. Both behaviors shipped in Claude Code version 2.1.205 as changes to auto mode.